An `exhausted` error that occurs because the Messages API can't accept an image, a document, a URL, or a file has an effect that depends on the thread. In a Claude Managed Agents session with async tools (beta), on a subagent's thread it isn't a stop: the server ends the scripts and closes their calls. On the primary thread, an error about any of those inputs is a stop. An `exhausted` error is a `session.error` event whose `retry_status` has the type `exhausted`.